**Scope limit of MCP Events: multimedia and high-throughput streams**

The Events extension of the Model Context Protocol (MCP), defined in SEP-3415 (created 2026-10-05, Final), does not cover multimedia or high-throughput streams. Streaming media has fundamentally different requirements for transport, framing and backpressure. The extension is designed for event rates at human and automation scale, which keeps the SDK surface tractable. A primitive for media would need to be a separate proposal.